**Half our team writes TypeScript and half writes Go. Do the environment methods for Claude Managed Agents line up between the two SDKs?**

They cover the same six operations, with two names that differ by more than capitalization. For Claude Managed Agents (beta), TypeScript and Python share `client.beta.environments`, and Go uses `client.Beta.Environments`:

| Python / TypeScript | Go |
| --- | --- |
| `create` | `New` |
| `retrieve` | `Get` |
| `update` | `Update` |
| `list` | `List` |
| `delete` | `Delete` |
| `archive` | `Archive` |

The pairs to remember are `create`/`New` and `retrieve`/`Get`. Neither SDK has an unarchive method, because archiving an environment is terminal. After `archive` or `Archive`, the environment is read-only and new sessions cannot reference it, though existing sessions continue.